`DISABLE_TELEMETRY`, `DO_NOT_TRACK`, and `CLAUDE_CODE_DISABLE_NONESSENTIAL_TRAFFIC` are telemetry opt-out variables for Claude Code, and opting out stops a session from reporting usage. They are the next thing to check when the **Allow Claude Code metrics logging** setting is on but the Claude Console's Claude Code dashboard has no data. Look for them in managed settings, and ask developers to inspect their environment and settings files. Unset any you find if those sessions should report usage.